Three requests landed in one week on the desk of a tooling engineer at a board-game publisher: review what staff did in Claude, forward those events to the security team's log system, and remove an outdated file from claude.ai. He assumed this meant three separate products.

All three map to the Compliance API, which security, legal, and compliance teams use to audit activity, feed events into downstream tooling, and retrieve or delete content. The first two jobs draw on the Activity Feed at `GET /v1/compliance/activities`, which needs a key with the `read:compliance_activities` scope.

The third job has a condition attached. Content endpoints (chats, files, projects, project attachments, and sessions) serve Claude Enterprise data only, and they require a Compliance Access Key carrying the relevant scope. The publisher's file is reachable if it belongs to a Claude Enterprise claude.ai organization.